`BetaManagedAgentsBashToolConfigParamsType`, an enum in v12 of the Claude API C# SDK, is named `Anthropic.Models.Beta.Agents.Type` in v13 (API version `2026-10-21`). A second beta enum was renamed in the same release: `BetaPackagesType` is now `Anthropic.Models.Beta.Environments.Type`. Each belongs to an optional property. That is why they were renamed and kept, whereas the single-member enums of required properties were removed in v13.